**Q: Total beginner with Claude Managed Agents here! I'd love my agent's sessions to get a second opinion from a smarter model while they work. Which part of the config does that?**

You want an advisor, which Claude Managed Agents supports in beta. It belongs to the agent's own configuration, so there is no tool definition to write. Inside the agent's `multiagent` block, add this setting and put your advisor model where the dots are:

```
"advisor": {"type": "enabled", "model": ...}
```

With that in place, the session's primary thread can consult the advisor model mid-turn. Tutorials that add a tool of type `advisor_20260301` to `tools` are describing the Messages API, which sets up the advisor differently.